The investigation-memo skill in Anthropic's `employment-legal` plugin takes one argument, the matter name, and is invoked like this:

```
/employment-legal:investigation-memo [matter name]
```

The command is identical for a first draft and for a revision. If a privileged investigation memo already exists, running it updates that memo. The plugin is part of the claude-for-legal repository on GitHub.